"Full access to this computer" is the highest permission tier for an artifact installed with Claude Desktop's beta Install as app feature. It lets the app run any program and read, change, or delete files without asking each time. It also covers the other permissions (notifications, keyboard shortcuts, floating over windows, and a menu bar item or tray icon) unless the user or the organization turned them off. Anthropic doesn't review apps before installation, so a user should allow it only if they trust everyone who wrote the app.